**Code review: request settings for a coding agent moving to Claude Sonnet 5**

The change under review switches a Claude API coding agent from Claude Sonnet 4.6 to Claude Sonnet 5 and keeps this setting, where `N` stands for the agent's thinking budget:

```text
thinking: {type: "enabled", budget_tokens: N}
```

**Blocking: this request fails.** That shape is manual extended thinking, where the caller supplies a token budget for reasoning. Claude Sonnet 5 does not support it and answers with a 400 error. It was already deprecated on Claude Sonnet 4.6 and has now been removed. The replacement is adaptive thinking combined with the effort parameter, which tunes intelligence against token spend. Deleting the `thinking` field is enough to get adaptive thinking on Claude Sonnet 5.

**Choose effort deliberately.** The available levels are `max`, `xhigh`, `high`, `medium` and `low`. This agent handles the team's hardest coding jobs, and `xhigh` is the recommended setting for the hardest coding and agentic use cases. `max` sits above it, offering absolute maximum capability without constraints on tokens spent.

**Check the output limit.** At `xhigh`, as at `high` and `max`, `max_tokens` needs spare room for thinking and tool calls. With a tight value, a long task can end as nearly all thinking, a truncated answer and `stop_reason: "max_tokens"`. Increasing the limit solves that, and so does lowering effort to `medium`.

**Prompts can stay for the first run.** Coding and agentic tasks are particular strengths of Claude Sonnet 5, and existing Claude Sonnet 4.6 prompts perform well on it unmodified.